# Workspace or organization? Choosing the right boundary on Claude Platform

Data handling settings for the Claude API apply at different levels. Some problems are solved with a setting on one workspace, and others call for a second organization.

## Problems a workspace solves

Covered Models, such as Claude Fable 5.1, require 30-day data retention unless the organization qualifies to use them with zero data retention (ZDR). An organization with a Legacy ZDR arrangement can enable that retention for a single workspace and leave the others on Legacy ZDR:

1. In the Claude Console, open the Data retention page at `platform.claude.com/data-controls/retention`.
2. Choose the workspace from the dropdown menu at the top.
3. Select **Standard data retention**, click **Save**, and accept the terms in the dialog box. Until they are accepted, retention stays off.

The setting can't be narrowed to one model, because it covers that workspace's requests to every model. In the default workspace it can reach further, to requests from people who signed in without choosing a workspace.

## Problems that need another organization

HIPAA readiness is enforced at the organization level. Two situations call for a separate organization:

- **A refused feature.** The Claude API rejects some features for HIPAA-configured organizations, such as `code_execution`. A workload that needs such a feature and doesn't require HIPAA readiness belongs in a separate organization.
- **PHI with a 30-day model.** If your Business Associate Agreement covers protected health information (PHI) only when you use ZDR, don't send PHI through a workspace with 30-day retention. Ask Anthropic support or your account team about a separate HIPAA-ready organization, and hold all PHI until they confirm that it's ready.